Whose name goes on an approval during plant setup is a question Claude puts to the user; the account is never used to fill it in. Similarly, a record passed along to another skill appears as a saved file with a summary instead of a block of raw YAML, and any memory block goes where the plant keeps its memory. These rules belong to the `onboarding` skill of the Claude for Manufacturing plugin, which takes all three from `shared/replies.md`.